**Viewing Claude Code output as a web page**

Terminal text isn't the only way to look at what a Claude Code session produces. The session can publish its output as an interactive web page at a private claude.ai URL, where you view it visually or pass it on to others. The page is live: republishing from the session refreshes that same page in place. Claude Code calls such a page an artifact, and your plan determines which sharing options it has.